**Q: Reviewing a pull request that adds Claude's bash tool. The session runs in a VM. The author says that covers resource use and oversight. Agree?**

The VM is the right foundation, but ask for two more controls. With the bash tool (`bash_20250124`) on the Claude API, your application owns the shell process and runs whatever command Claude requests. First, set resource limits on that process for CPU, memory and disk; `ulimit` is one way to do it. Second, log every command together with its output, so that you can audit what ran.

Both come in addition to isolation in a container or virtual machine. While you're reviewing, check for two related controls: allowlist validation of commands before they run, and redaction of secrets from output before it returns to Claude.